**By default I'd expect workspace data to live on Anthropic's side. What's the feature called that moves it into a bucket we own, and can we just switch it on?**

The feature is customer-owned storage, part of Enterprise Frontier Safeguards (EFS). It keeps a workspace's data in a bucket inside your own cloud account instead of in Anthropic-managed storage, and the bucket can be Amazon S3 or Google Cloud Storage.

EFS is in beta, and your access to it comes through your agreement with Anthropic. Examples of such terms are the Internal use only terms, the Commercial Terms of Service, and the Service Specific Terms. Setup also involves work on your side, since you create the bucket and its encryption key yourself.